**Why `*.example.com` misses `example.com` in a Claude Tag rule**

A Claude Tag network rule whose only host is `*.example.com` does not apply to requests for `example.com` itself. To reach the bare domain along with the wildcard, name it as a separate entry: `["example.com", "*.example.com"]`. Valid entries are plain hostnames and domains prefixed with `*.`. The rule is a Bundle Domain, and this array goes in `match.hosts` of an Update Bundle Domain request, a beta endpoint of the Claude API.